# Questions and answers: moving Claude Code to another provider

**Will Claude Code still run if we switch providers?**
Yes. The CLI works with a Claude subscription, the Anthropic Console, Amazon Bedrock, Claude Platform on AWS, Google Cloud (Anthropic managed), Google Cloud (Google managed), and Microsoft Foundry. What changes is the set of reachable features, which follows from how you authenticate.

**Which features exist everywhere?**
CLAUDE.md memory, skills, hooks, plugins, subagents, commands, and MCP servers work on every provider. So do the Agent SDK, the VS Code and JetBrains extensions, checkpoints, sandboxing, Workflows, OpenTelemetry metrics, and the managed settings file. Three of these have provider-specific differences: MCP servers, subagents, and commands.

**Do our claude.ai connectors come along?**
They load only while the claude.ai subscription is the active authentication method. A session authenticated with a Console API key or through Bedrock does not load them.

**Does the built-in Explore subagent keep the same model?**
That depends on the route when the parent conversation runs Fable. In that case Explore runs on Opus with a Claude subscription, an Anthropic Console account, or an LLM gateway reached through `ANTHROPIC_BASE_URL`. On the other providers it runs on Fable, and Claude Platform on AWS belongs to that second group.

**Which commands do we lose on a cloud provider?**
`/design-sync` and `/import` are unavailable there, as is `claude import`, the subcommand form of `/import`. Going through a Claude apps gateway removes them too.